**Q: My impression is that Claude Code is only for small, one-step edits, not anything I'd plan a sprint around. True?**

Anthropic describes it differently. In introducing its webinar "Claude Code for State and Local Governments," Anthropic says that Claude Code, its agentic coding tool, handles the multi-step engineering work that normally takes a sprint, a team's fixed development cycle. The company names four examples. Claude Code can read and explain an undocumented system, generate the tests that are missing, make a targeted change with confidence, or scaffold a new service end-to-end. Both the list and the comparison to a sprint are Anthropic's own characterization of the tool.